In Google Slides, the Claude for Google Workspace add-on (announced by Anthropic in public beta on October 6, 2026) lets Claude build new slides from the deck's own layouts and themes, so they match the rest of the deck. Claude can then check its work and flag elements that overlap or run off the slide, as well as text that is hard to read.